**Inside the `format` prompt text**

The `format` prompt from Claude Academy's Introduction to Model Context Protocol course shows two things the text of an MCP prompt (a server-provided instruction template) can do. It interpolates the `doc_id` argument between XML-style `<document_id>` tags, and it points Claude to a specific tool, `edit_document`, for making the changes. An excerpt of the Python f-string:

```python
prompt = f"""
The id of the document you need to reformat is:
<document_id>
{doc_id}
</document_id>
Use the 'edit_document' tool to edit the document.
"""
```